A school administrator, Odette, told Claude in a Slack thread to schedule parent meetings around a Tuesday assembly. The assembly has moved to Thursday. She is deciding whether to fix her original message, delete her follow-up reply, or say something new.

For Claude Tag, which is Claude working inside a team's Slack channels, the new reply is the right choice. Claude responds to replies. An edit reaches it only as a note showing the text before and after, and the deletion of a reply doesn't reach it at all, so Claude keeps the version it already read.

Odette states the change in the same thread:

```
Correction: the assembly is on Thursday, not Tuesday. Please rework the schedule around that.
```

The same method walks back any message Claude has already read. While the session is running, the reply needs no new `@Claude` mention.